**`idle` with `budget_reached` or `requires_action`**

`idle` with `budget_reached` is what a Claude Managed Agents session (beta) reports once its workflow runs pause at the budget, and `requires_action` replaces `budget_reached` when a tool call is waiting as well. Either raising or removing the budget resumes the runs that it paused, with two exceptions. Runs that an interrupt also paused don't resume from the change. If the session's usage includes a model with no list price, raising doesn't help and only removal does.